A finance partner builds a per-team chargeback sheet, sums the rows, and gets more than the company spent on Claude in total. He suspects a bug in his formula.

The overlap comes from the data. In the Claude API's beta Get Cost By Dimension endpoint (`GET /v1/organizations/analytics/cost`, header `anthropic-beta: analytics-usage-cost-2026-08-24`), `group_by[]=rbac_group_id` breaks cost out by RBAC group, meaning team. A user in several groups contributes their full usage to each group's row, so named rows overlap and their sum can exceed the organization total. For the true total, he runs the same query without `group_by[]`.

Each ID uses the tagged `rbac_group_...` spelling that the activity resources use, so a team has one ID across resources and it works as an `rbac_group_ids[]` filter value. A null `rbac_group_id` is the single unassigned row for users in no group on that UTC day.